A logistics company runs an internal IT portal, and one of its engineers is tired of clicking through admin screens whenever a regional team changes how Claude is set up in its Slack channels. She wants to script the changes and starts by searching the Claude Console for the right workspace.

The tool for this job is the Claude Tag API, a beta API that manages Claude Tag in Slack. It is available to Claude Enterprise organizations only, so her first check is whether the company has a Claude Enterprise organization. The Console is the wrong place to look: Claude Tag is a claude.ai product, unrelated to the Claude Console and to Claude Platform organizations, workspaces, and API usage. The Platform workspaces where her team builds its shipment-tracking app have no bearing on it.